Three block-level `cache_control` markers plus a top-level `cache_control` field fit within the breakpoint limit of a Claude Messages API request, but four markers plus that field do not, and the API returns a 400 error. The arithmetic follows from a limit of 4 breakpoint slots for prompt caching. The top-level field, known as automatic caching, is compatible with explicit cache breakpoints but occupies one of those slots itself.